**Making an HTTP request from a Claude Code mod**

*How does my mod call a web API? And what comes back?*

The hooks module has no network access of its own, so the request goes through the mods API, the `$` argument of your hook. Call `$.http.fetch(url, init)`, which works over `http` or `https`. It resolves after the response body has been read, giving you an object with `status`, `ok`, `headers`, and `text`. This hook handles a `/health` command that the mod registered earlier:

```javascript
on('command.run', { command: 'health' }, async ($, e) => {
  const { status, ok, headers, text } = await $.http.fetch('https://example.com/health')
  return { text: 'Status ' + status }
})
```